Throttling is the remedy when a Zoom REST API client hits a 429 rate limit error, and the request rate is the thing to check. A 400 validation error points instead to the request body, whose field formats should be compared with the docs. Both remedies come from the common-fixes table in the REST API common-errors reference of the partner-built Zoom plugin, in anthropics/knowledge-work-plugins.